**Design note: planning several credentials in one Claude Tag Bundle**

This note covers a provisioning tool built on the Claude Tag API, which is in beta and limited to Claude Enterprise organizations. The tool adds and edits credentials, the secrets that Claude Tag attaches to Claude's matching requests.

**Rejected overlaps.** An add or an update fails with `409` in two cases within a Bundle. In the first, the credential's hosts and path prefixes are identical to those of another credential that isn't read-only; reordering the lists makes no difference. In the second, it covers a host already covered by a read-only credential, meaning one that the API can read but not update or delete. Different paths don't avoid this second conflict.

**Accepted overlaps.** Other overlaps are stored, yet they affect Claude's requests. Among several matching credentials, the order of precedence decides which is sent, and a tie at one level can't be steered. A matching allow entry can cost the request its credential in some channels. The tool therefore keeps credentials on separate hosts or paths and creates no allow entries for them.

**Edits.** Omitted fields survive an update. `display_name` swaps the name, while `allowed_hosts` and `path_prefixes` overwrite the full list, so the tool always sends complete lists. For `bearer` and `basic`, `auth` is replaced whole. For `gcp_service_account_key` and `oauth2_jwt_bearer`, only the fields sent change, and `null` resets an optional one.

**Type changes.** Any `auth` in an update carries the existing `type`, which is fixed. Moving to a different type means deleting the credential and adding a new one.